While wiring Claude events into a utility company's security monitoring system (its SIEM), a developer pastes the key into the forwarder's config file and commits it so the deployment picks it up. A reviewer blocks the merge.

The reviewer is right. Both key types for the Compliance API should be handled like production database credentials: Compliance Access Keys (`sk-ant-api01-...`) and Console Admin API keys (`sk-ant-admin01-...`). They go in a secrets manager, never in source control and never in SIEM forwarder configuration. This change broke both rules at once.

The stakes follow from what a key can hold. A Compliance Access Key with `read:compliance_user_data` reads every chat, file, project and session transcript in the organizations it covers, and one with `delete:compliance_user_data` can permanently delete chats, files, projects and code artifacts. The developer moves the key into the secrets manager and removes it from the config.